Claude Team and Enterprise organizations gained general access to pull request reviews in Claude Code on October 15, 2026, the date of Anthropic's announcement. The capability had earlier been released as a research preview, and the announcement marked the end of that stage. The feature that reached general availability for those two plans is called Code Review.